The Claude API supports extended thinking, the legacy feature that sets a reasoning token budget with `budget_tokens`, on five models through the Messages API.

| Status | Models |
| --- | --- |
| Available | Claude Mythos Preview, Claude Opus 4.5, Claude Haiku 4.5 |
| Deprecated | Claude Opus 4.6, Claude Sonnet 4.6 |

Claude 4.7 and later models are absent because they reject requests that use the feature, returning a 400 error. Adaptive thinking is the recommended alternative, including for any model that accepts both.